Keeping a trained scVI model for later use is the fifth and last step of the scVI integration workflow in `scrna_integration.md`, a reference in the bio-research plugin's scvi-tools skill. The model is written out with `model.save("scvi_model/")`. Bringing it back involves the saved path and also the AnnData object, which is supplied at load time. The method for this is `scvi.model.SCVI.load`:

```python
model = scvi.model.SCVI.load("scvi_model/", adata=adata)
```